**Is `high` still the effort level I get by default on the newest Sonnet?**

Not on Claude Sonnet 5.6. Its default effort level is `medium`, while Claude Sonnet 5.5 defaults to `high`. The API returns no error when the default changes, so code that never set effort drops a level silently after the model swap. If you want Claude Sonnet 5.6 to run at `high`, set that level explicitly in your requests.

Don't treat the labels as equivalent across models, though. A given effort level doesn't produce the same amount of thinking on Claude Sonnet 5.6 as on Claude Sonnet 5.5. Try several levels against your own tasks before you settle on one.